Marcus, a freelance web developer, is about to shut Claude's shell commands out of his home directory. He plans to copy his name, email and ignore rules into each repository so that commits still carry his identity.

That copying is unnecessary. When Claude Code runs with sandboxing on and `permissions.blockReadsOutsideWorkingDirectories` (v2.1.257 or later) set to `true`, it re-opens global git configuration to sandboxed commands so `git` keeps his identity and settings. The files covered are:

- `~/.gitconfig`
- the `config`, `ignore`, and `attributes` files under `$XDG_CONFIG_HOME/git`, which is `~/.config/git` by default
- files the global configuration names through `[include]`, `[includeIf]`, `core.excludesFile`, or `core.attributesFile`

Stored credentials are treated differently: `~/.git-credentials` and `$XDG_CONFIG_HOME/git/credentials` remain blocked. On Linux and WSL2, a configuration file that is a symlink can also stay unreadable at its own path.